Microsoft Foundry (hosted on Anthropic) lists mid-conversation system messages as available in the Messages API for Claude Fable 5.2, Claude Mythos 5.2, Claude Fable 5.1, Claude Mythos 5.1, Claude Fable 5, Claude Mythos 5, Claude Opus 5.6, Claude Opus 5.5, Claude Opus 5, Claude Opus 4.8, Claude Sonnet 5.6, Claude Sonnet 5.5 and Claude Haiku 5.5. With these models, a developer appends a `role: "system"` message to `messages` at the point where a new instruction becomes relevant.